An AI agent has to authenticate before it works with CloudBees Unify, the DevSecOps platform for building, releasing and securing software. The sign-in that serves the platform's web interface is also the one the agent uses. This is how authentication is described in the Claude marketplace listing for the connector involved, the CloudBees Unify MCP Server.